**I'm filling in an internal table of the API routes our GitHub agent touches. Which Claude Managed Agents paths does the data-handling status cover? Just sessions, I assume, since the repo is mounted there.**

Sessions are one of three. The data-handling status of GitHub access in Claude Managed Agents (beta) applies to these endpoints:

- `/v1/agents`
- `/v1/sessions`
- `/v1/environments`

The same status goes in all three rows of your table. GitHub access is not eligible for HIPAA. It is also not eligible for zero data retention (ZDR), except for self-hosted Managed Agents under Legacy ZDR. So the route where you define the agent and the route for environments fall under that status along with the route that creates the session and mounts the repository.